No cursor handling is needed to walk through all sessions of the beta Sessions API from the Claude TypeScript or Python SDK. TypeScript uses an asynchronous loop:

```typescript
for await (const session of client.beta.sessions.list()) {
  console.log(session);
}
```

The Python form is an ordinary loop, `for session in client.beta.sessions.list()`. In both languages the SDK passes along each response's `next_page` cursor and keeps moving forward through the pages, a behavior known as auto-pagination.